**Design note: the Claude GitHub App's role in Code Review**

Code Review, in which Claude reviews GitHub pull requests for a Claude organization, runs on Anthropic infrastructure. Repositories therefore need no added workflow files. What setup does require on the GitHub side is the Claude GitHub App, installed and linked to the Claude organization.

**Who installs it.** Installing and linking both call for an Owner of the GitHub organization. This is a different role from the Owner or Claude Ship admin in the Claude organization who turns Code Review on. If two people hold those roles, the GitHub owner should finish installing and linking before the Claude admin begins.

**What the installer decides.** GitHub's install page asks for three things in turn: the GitHub organization that owns the repositories, the repositories the app is allowed to access, and approval of the permissions the app requests. The second choice determines what appears later in Claude's **Add a repository** dialog.

**Why the permission request looks large.** The app asks for more than a review uses. Other Claude features, GitHub Actions among them, share the same permission set, so the request should not be read as a description of what Code Review itself uses.

**How linking completes.** After the install, the browser tab returns to Claude. A **Finish connecting GitHub** button may be shown there, and clicking it ties the installation to the Claude organization. Back in the admin page's tab, the repository list in the dialog refreshes.